**Q: How long until a swapped server cert takes effect on a Claude Enterprise MCP tunnel? Also, my Helm pods are sitting in `Init`.**

On a running install, expect confirmation within 2 minutes of writing the new `tls.crt` and `tls.key`. The sign is this line in the log of `mcp-proxy`, the tunnel's proxy:

```
TLS certificate reloaded
```

Read that log on each install rather than on just one of them.

Your case is the exception. When the pods are in `Init` on Helm, delete them so that they restart, and skip the log check altogether. This guidance is for renewing a server certificate that you issued from your own certificate authority (CA).